**Pre-approving npm commands for split-pane teammates**

To approve an action in advance for both the lead and every split-pane teammate of a Claude Code agent team, supply the rule when you launch the lead from your shell:

```bash
claude --settings '{"permissions":{"allow":["Bash(npm *)"]}}'
```

The rule sits under `permissions.allow` in `--settings` and lasts for that session. This route is needed because Claude Code doesn't hand `--allowedTools` to split-pane teammates, the ones that run in their own panes. The agent teams feature itself is experimental and is enabled by `CLAUDE_CODE_EXPERIMENTAL_AGENT_TEAMS=1`.